`self_hosted` is the config type that identifies a self-hosted sandbox in Claude Managed Agents:

```
config: {type: self_hosted}
```

The same setup uses `ANTHROPIC_ENVIRONMENT_KEY`. Choosing it changes who is responsible for security. The customer owns the hardening, the egress, the custody of keys and the trust boundaries, and there are things Anthropic cannot do for a sandbox that the customer hosts.